"We plan to take a common Claude use case to production. Which resource treats that in depth?" Among the five learning resources of Claude Platform, one is described as a set of in-depth production guides for building common use cases with Claude. Those are the use case guides, and a reader reaches them through their overview page, https://platform.claude.com/docs/en/about-claude/use-case-guides/overview.